Agent Battle ranks participants by diamonds collected in Minecraft, with fewest tokens breaking ties, so anything that changes how the agent mines is of interest. One lever that this Anthropic workshop supplies, in its README's wording, is a mining skill that participants can choose to opt into. It is stored in the `skills/` directory within `agent-battle/` in the `anthropics/cwc-workshops` GitHub repository.